Two engineers at a freight-quoting startup create API-key credentials for their agent, and they get different results. One engineer's key is inserted into both headers and bodies, while the other's is inserted only into headers.

The difference comes from create-time defaults in Claude Managed Agents vaults (beta). An `environment_variable` credential stores a secret that replaces a sandbox placeholder in outbound requests, and `injection_location` selects the request parts through its `header` and `body` booleans.

The first engineer left `injection_location` out completely, which enables both locations. The second supplied the object with one field:

```json
{"injection_location": {"header": true}}
```

Once the object is present on create, every field missing from it becomes `false`, so `body` was switched off. The pair can confirm what each credential does by reading the response, which reports both fields with their resolved values.